An agency runs a Rust service that writes ad copy with Claude. Its API key isn't scoped to one workspace, and the developer needs requests to say which workspace they belong to.

The Claude API Rust SDK (the `anthropic` crate, in beta) offers two ways to name it. The first is per request: set `.workspace_id("wrkspc_...")` on each request's params. The second is per client: build the client with the workspace ID as a default header.

```rust
let client = anthropic::ClientBuilder::from_env()
    .default_header("anthropic-workspace-id", id)
    .build()?;
```

In that code `id` holds the workspace ID. One limit applies to the second approach: the Admin API refuses the `anthropic-workspace-id` header. If the service also makes Admin API calls, it should send them through a client built without that default header.